**Q: Who runs which commands in Claude for Law School Clinics?**

The plugin, from Anthropic's claude-for-legal repository, describes two roles. The supervising professor runs `/cold-start-interview` once, which configures the clinic's context. If the clinic has enabled formal review, the professor also runs `/supervisor-review-queue` to review student work.

Students start the semester with `/ramp`, the onboarding command. After that, the README's role table lists these commands for their case work:

```
/client-intake
/draft
/memo
/research-start
/status
/client-letter
```

What students get from these commands is described as "Starting points — never final work product."